The Claude Tag section of the Analytics dashboard, at `claude.ai/analytics/claude-tag`, reports spend trends for Claude Tag, which is Claude working in Slack. For a period that you pick, it shows total spend, projected spend, spend by channel, and spend by kind of work. Anyone with permission to view the Analytics dashboard can open it. The page is read-only and has no controls, so nothing about Claude Tag can be changed there.